A daily CronJob in Anthropic's MCP tunnel Helm chart (Claude Platform, research preview, programmatic access) renews the server certificate when renewal is needed. It does this locally and makes no calls to the Tunnels API. The job runs under its own ServiceAccount, distinct from the setup component's and also named from the Helm `fullname`. Its only permission requirement is Kubernetes RBAC, which the chart grants, so the Workload Identity Federation rule can leave it out.